Okta's org authorization server issues tokens from `/oauth2/v1/token`, a path that holds no authorization server ID. Okta publishes no signing keys for those tokens, so external parties cannot validate them, and they are unusable for Claude API Workload Identity Federation. The token has to be issued by a custom authorization server, a category that includes the built-in `default` server. Custom authorization servers in turn require that the Okta organization have API Access Management enabled.